**Code review: a sandbox profile that refreshes its own tokens**

The change under review runs an agent in a sandbox for one customer, using that customer's OAuth access token from Linked billing, a feature of the Claude Platform OAuth beta. The author proposes three things: put a `client_id` in the sandbox's profile, copy the customer's refresh token into the sandbox, and let the sandbox tell the token service which customer it works for.

**The `client_id` has to go.** When a `user_oauth` profile carries a `client_id`, the Anthropic SDK expects to find a refresh token in the file and runs refreshes on its own. The profile at `configs/customer.json` should contain only this:

```json
{
  "version": "1.0",
  "authentication": {
    "type": "user_oauth"
  }
}
```

**The refresh token stays on the back end.** A sandbox gets the access token alone. Refreshing is the back end's job, and so is sending each new access token to the sandbox.

**The sandbox can't name its own customer.** The token service should derive the customer from the sandbox's identity, such as its pod identity, and ignore anything the sandbox supplies for that purpose. It then sends only the token of the customer that the sandbox serves.

**One more item from the deployment settings.** The sandbox has an identity token mounted and can reach the cloud metadata server. Remove both. Sandbox code that gets a JWT matching the app's client authentication or a federation rule could act as the app or as one of its service accounts.